**Question:** Search result content blocks with Claude on Amazon Bedrock: which beta header do I send to turn them on?

**Answer:** You don't send one. On November 21, 2025, search result content blocks became available on Amazon Bedrock with no beta header required. A beta header is the opt-in header that some Claude features needed while in beta, and the Bedrock release of search result blocks came without that step. If you copied setup notes that add a beta value for this feature on Bedrock, check them against that date. The November 21, 2025 announcement was specific to Amazon Bedrock and to search result content blocks, so it tells you nothing about headers for other features.